The Drafts MCP server, a Model Context Protocol server that lets AI assistants interact with the macOS Drafts app through AppleScript, includes two tools for the app's actions:

```
drafts_list_actions
drafts_run_action
```

The first is for listing actions and the second is for running one. Running actions programmatically is one of the abilities that the Drafts listing in the Claude marketplace names, alongside managing drafts, workspaces and tags.